Each `AskUserQuestion` call in `/claude-api hillclimb`, the loop that improves a Claude-powered app against a fixed eval, holds at most four related questions, and every question offers two to four concrete options. The recommended option goes first with the label "(Recommended)". Typical contents are what is in scope to change, which change to try next and whether to spend another round. Headless runs that lack the tool fall back to one short question at a time.